**A colleague told me Tanium Cloud only flags problems like missing patches, and then our staff have to go and fix everything by hand. Is that how it works?**

Not according to its Claude Marketplace listing, which describes Tanium Cloud as handling the fix as well as the detection. The listing says the endpoint security and management product can "find and fix vulnerabilities, misconfigurations, and missing patches autonomously". Three kinds of problem are named there, and both steps, finding and fixing, are described as autonomous. The listing also presents this capability as converging IT operations and security on one platform, which brings the two functions together in the same product.